Rampify, an SEO and AI search visibility plugin in the Claude marketplace, asks the user to connect a site a single time. According to Rampify's listing, Claude can then do three things with that site: see how it shows up in Google and in AI answers, plan what to write or fix, and measure what changed.